The `organization_id` segment of `/v1/compliance/organizations/{organization_id}/security_posture` selects whose Security posture results Claude Platform's Compliance API returns. It takes the `uuid` of a linked organization as reported by List organizations, and anything else yields 404. Which organizations may be named depends on the Compliance Access Key: a key for the parent organization accepts any linked organization, while a key for a single organization is limited to that one.